Checking that a Claude Code mod behaves correctly doesn't require starting a session, logging in, or being online. Once you have written automated tests for the mod, change into the mod's directory in your shell and launch them all from there with one command. That command is `claude plugin test`:

```bash
claude plugin test
```